**Building a dashboard row that says "agent X needs input." Which event and fields do I read in Claude Managed Agents?**

Watch the primary thread, meaning the session-level event stream, for `session.thread_status_idle` with a `stop_reason` of type `requires_action`. That combination marks a subagent that is waiting on your client:

```json
{
  "type": "session.thread_status_idle",
  "id": "sevt_01ABC...",
  "session_thread_id": "sthr_01DEF...",
  "agent_name": "code-reviewer",
  "stop_reason": {
    "type": "requires_action",
    "event_ids": ["sevt_01XYZ..."]
  }
}
```

For the row's label, `agent_name` gives the agent, here `code-reviewer`. The `session_thread_id` field names the subagent's own thread, and `stop_reason.event_ids` lists the IDs of the pending events. One timing caveat applies: this idle event can reach the primary stream before the tool-use events that it lists. Session threads are a beta feature of Managed Agents (header `managed-agents-2026-04-01`).